**Q: Which webhook events tell me a Zoom RTMS stream has begun or ended? I need to cover every product.**

Six event names cover all Zoom RTMS products, according to the `@zoom/rtms` SDK Quickstart in the partner-built Zoom plugin for Claude. Three mark a start and three mark a stop, with one pair each for meetings, webinars and Video SDK sessions:

```javascript
const RTMS_EVENTS = ["meeting.rtms_started", "webinar.rtms_started", "session.rtms_started"];
const RTMS_STOP_EVENTS = ["meeting.rtms_stopped", "webinar.rtms_stopped", "session.rtms_stopped"];
```

The prefix names the product (`meeting`, `webinar` or `session`), and the suffix is either `rtms_started` or `rtms_stopped`. Checking an incoming event against these arrays with `includes(event)` lets one handler serve all three products.